# Troubleshooting: Claude Code Review didn't review a pull request

**A comment on the pull request says the review was skipped.** Claude Code Review skips reviews when one of three budgets runs out, and also once the remainder is smaller than the expected cost of one review. All three are managed at claude.ai/admin-settings/usage:

| What ran out | Remedy |
| :- | :- |
| Monthly limit for the Claude Code Review service | Wait for the reset at the start of the next billing period, or raise the limit so reviews resume sooner |
| Organization's overall monthly spend limit for usage credits | Raise it |
| Organization's usage credits balance | Add credits |

**The repository has its own monthly spend limit.** Code Review skips paid reviews once too little of that limit is left to cover one. PR Steward, which can push fixes to pull requests and has a separate limit, behaves differently at its cap: it pauses or stops, and it can spend past the limit first.

**The pull request is a draft or comes from a fork.** Automatic reviews pass over both kinds, and pushing more commits to them doesn't start any.

**The repository contains a Claude Approvals policy file.** With such a file present, automatic reviews can stop. The reverse is also possible: reviews can start that **Review runs**, the repository's setting for when reviews happen, would not have started.